**New to tunnels on the Claude API. What information do I actually get about each tunnel when I list them?**

An example 200 response from List Tunnels (`GET /v1/tunnels`) shows six fields on a tunnel object in the `data` array: `id`, `archived_at`, `created_at`, `display_name`, `domain` and `type`, where `type` has the value `"tunnel"`. With placeholder values it looks like this:

```json
{
  "data": [
    {
      "id": "id",
      "archived_at": "2019-12-27T18:11:19.117Z",
      "created_at": "2019-12-27T18:11:19.117Z",
      "display_name": "display_name",
      "domain": "domain",
      "type": "tunnel"
    }
  ],
  "next_page": "next_page"
}
```

In this example, `archived_at` and `created_at` are timestamps. The Tunnels API is in research preview, requires the `anthropic-beta: mcp-tunnels-2026-06-22` header, and may change without a deprecation period.